**`claude rm <id>`**

`claude rm <id>` removes a background session from Claude Code's list of background sessions. The conversation transcript is not deleted: it stays on the local machine and is still available through `claude --resume`.

```
claude rm 7c5dcf5d
```

Removal doesn't always go through, because Claude Code can refuse to delete a session on account of that session's worktree.